**Putting together an upgrade checklist for Claude Opus 4.8. Our app drafts newsletters in a strict brand voice. Does tone need its own line item?**

Give it one. Prose style in long-form writing might shift with any new model, and Claude Opus 4.8 is no exception. A product that relies on a specific voice should re-evaluate its style prompts against the new baseline.

That baseline on Claude Opus 4.8 leans direct and opinionated, with minimal validation-forward phrasing and sparing emoji. Generate some newsletters with your current style prompt, compare them with the brand voice, and revise the instructions wherever the two differ. A brand that sounds warmer or more conversational can state that tone explicitly in the prompt.